**Prosper Global's Sudan research: market dataset analysis**

Prosper Global's Sudan research included a market dataset analysis carried out on the humanitarian organization's monitoring, evaluation, and learning (MEL) side. The Claude customer story on Prosper Global reports that, with Claude, this analysis went from about a week to a day and a half. It adds that the processing script for the analysis was in production at the time the story was written.